An office manager at a craft brewery suggests stamping "privileged" on every internal note about a trademark demand, just to be safe. The brewery's outside lawyer is not convinced the stamp is harmless.

The `/ip-legal:cease-desist` skill in Anthropic's claude-for-legal ip-legal plugin does not mark every triage memo the same way. It tells Claude to insert exactly one privilege inheritance block, chosen by the user's role, read from `## Who's using this` in the plugin config, and by the matter type (trademark, copyright, patent, OSS or other). The reason is that the memo records a first-pass merit read on an adverse assertion, and whether it is privileged depends on who prepared it and what it is about. The skill warns of harm in both directions: a false "privileged" marking creates a discoverable admission that reads as a concession, and under-marking a genuinely privileged memo can waive the protection.